**Passing a check that never ran**

Suppose a harness removes all `thinking` blocks before resending history to the Claude API. Its preserved-thinking measurement will look perfect, since the check, which compares the conversation before a replayed block, has no block to examine. A sample made of opening requests has the same weakness, as can one made of brief turns that produced no thinking. Guard against this on each run by looking first at how much thinking went back to the API: the replayed-thinking count.